"Who changed this setting, and when?" and "What is enforced right now?" are answered by different parts of the Compliance API. The first question belongs to the Activity Feed, where changes to most organization settings show up as events. The second calls for resolved values as they stand at the moment of the request, with no snapshot kept, and those come from the effective organization settings endpoint.